**Q: CVE-2026-2796: that's a Firefox bug Claude found, correct? Did Claude exploit it too?**

Correct on the first point, and yes on the second. CVE-2026-2796 was one of the vulnerabilities that Claude found in Firefox, so it was not the only one. According to Anthropic, Claude also wrote an exploit for it. An Anthropic article dated March 6, 2026, titled "Reverse engineering Claude's CVE-2026-2796 exploit," examined how Claude wrote that exploit. Anthropic described the post as one that "dives deep into how Claude wrote an exploit for one of the vulnerabilities it found in Firefox."